Transcripts from Claude Managed Agents sessions stay in place until you delete them, since sessions are stateful resources. The data handling status for memory stores, the beta feature that carries agent memory from one session to another, sits alongside that behavior. Apart from self-hosted Managed Agents under Legacy ZDR, which is the one exception, memory stores are not eligible for zero data retention (ZDR).